# How to configure a slow language server in a Claude Code plugin

A Claude Code plugin can declare an LSP (Language Server Protocol) server, which gives Claude diagnostics and code navigation for a language. The entry lives in `.lsp.json` at the plugin root or under the `lspServers` key in `.claude-plugin/plugin.json`. When the server takes a long time to start, adjust its two timeout fields this way.

1. Find out how long the server needs to answer the initialize request.
2. Leave `startupTimeout` out of the entry.
3. Set `requestTimeout` to a value above that time. Without the field, requests time out after `60000` milliseconds.

For a server that needs about 90 seconds to initialize, `.lsp.json` could read:

```json
{
  "gopls": {
    "command": "gopls",
    "args": ["serve"],
    "extensionToLanguage": {
      ".go": "go"
    },
    "requestTimeout": 120000
  }
}
```

Run `/reload-plugins` or start a new session to load the change.

## What each choice does to a slow start

With no `startupTimeout`, requests wait for the server. Should startup outlast `requestTimeout`, Claude's LSP tool calls come back immediately with an `is still starting` error, and they keep doing so until the server is ready.

Setting `startupTimeout` has harsher results. A server that misses the deadline causes the waiting request to fail, and Claude Code stops the server. The next request triggers a restart, which can happen up to `maxRestarts` times, three by default. Once the final restart has also timed out, or if `restartOnCrash` is `false`, the server remains stopped until you run `/reload-plugins`.